**Questions developers ask before installing the `claude-api` skill**

*What exactly is being installed?*
An open-source Agent Skill named `claude-api`. It supplies Claude with current, detailed reference material: API reference, SDK documentation and best practices. That material targets two Anthropic surfaces, the Messages API and Claude Managed Agents, which is in beta.

*Do Claude Code users have to install anything?*
No. Claude Code ships with the skill bundled. For any other environment that supports Agent Skills, the skill is published in the open-source Anthropic skills repository at github.com/anthropics/skills, and it can be added with `npx`:

```bash
npx skills add https://github.com/anthropics/skills --skill claude-api
```

*My backend is written in Ruby. Is it covered?*
Yes. Ruby is one of eight languages, alongside Python, TypeScript, C#, Go, Java, PHP and cURL. The same eight apply to the Messages API and to Managed Agents.

*Won't documentation for eight languages and two surfaces fill the context?*
The skill avoids this through progressive disclosure, which means that Claude reads only the parts that matter for the work in front of it. Three things narrow the selection: the project's language, the surface in use (Messages API or Managed Agents), and the task, such as tool use, streaming or batches. A Ruby developer adding streaming to a Messages API call gets the documentation relevant to that combination and not the whole collection.

*Can I call it on purpose?*
Type `/claude-api` in any environment where the skill is installed. The command works alone, and it also accepts a subcommand or ordinary prose after it:

```text
/claude-api add streaming to this Ruby endpoint
```